**How to page through user profiles in alphabetical order**

The beta List User Profiles endpoint of the Claude API (`GET /v1/user_profiles`) returns results one page at a time. These steps retrieve an organization's profiles sorted by name.

1. **Choose the sort.** Two optional query parameters work together. `order_by` names the field, either `created_at` or `name`, and `order` gives the direction, either `asc` or `desc`. Their defaults are `created_at` and `desc`, so an A-to-Z list needs both `order_by=name` and `order=asc`.

2. **Choose the page size.** `limit` caps how many profiles one response holds. It accepts values from 1 to 100, and a request without it gets at most 20.

3. **Request the first page.** Leave the `page` parameter out:

```bash
curl "https://api.anthropic.com/v1/user_profiles?order_by=name&order=asc&limit=100" \
    -H 'anthropic-version: 2026-10-21' \
    -H "Authorization: Bearer $ANTHROPIC_API_KEY"
```

4. **Read the response.** The profiles are in `data`, an array of `BetaUserProfile` objects. Beside it is `next_page`, a cursor, meaning a string that tells the API which page to return next.

5. **Send the cursor back.** Pass the `next_page` value as `page`:

```bash
curl -G https://api.anthropic.com/v1/user_profiles \
    -d order_by=name -d order=asc -d limit=100 \
    --data-urlencode 'page=page_MjAyNS0wNS0xNFQwMDowMDowMFo=' \
    -H 'anthropic-version: 2026-10-21' \
    -H "Authorization: Bearer $ANTHROPIC_API_KEY"
```

The cursor shown is an example value, so substitute the one from your own previous response.

6. **Stop at `null`.** Repeat steps 4 and 5 until a response has `"next_page": null`, which means that there are no more results.